# Decision guide: where a disagreement in an MCP group gets settled

SEP-2149, the Model Context Protocol (MCP) governance proposal for Working Groups (WGs) and Interest Groups (IGs), decides the venue by the kind of dispute. It was created on 2025-01-15 and is Final, meaning that it shows the accepted design and no later changes.

| Situation | Where it goes |
| - | - |
| Technical or design disagreement within a WG's scope | Local first: lazy consensus, then a formal vote, then escalation |
| Technical or design disagreement within an IG's scope | The Facilitator attempts rough consensus before escalating |
| Whether a topic falls within the group's charter | Directly to Core Maintainers |
| Whether the group has the right to decide a matter | Directly to Core Maintainers |
| Conflict spanning multiple WGs or IGs | Directly to Core Maintainers |
| Code of conduct or behavioral concern | Directly to Core Maintainers |
| Membership or participation dispute | Directly to Core Maintainers |
| A WG Lead closed your SEP (Specification Enhancement Proposal) during triage because it does not fit the roadmap | Read the documented rationale; authors may appeal to Core Maintainers |

The local routes differ because the groups differ. A WG makes binding decisions and tries each step in order, with its Lead escalating when a vote lacks quorum, does not pass or is contested. An IG typically makes no binding decisions, and its output is recommendations, problem statements and use cases. An IG that adopts the optional WG Member tier may use the WG process for internal decisions.

Once an escalation reaches the Core Maintainer group, that group designates one Core Maintainer to resolve it and report back. This person should not share an organizational affiliation with the parties involved. The outcome is binding guidance, a request for more information, or a recommendation that the full Core Maintainer group deliberate.